# Timeline: A Sales Call with the Common Room Plugin

This timeline follows one external call through the Common Room plugin, a partner-built plugin for Claude.

**Start of the week.** The rep says "prepare my week," which loads the `weekly-prep-brief` skill, or runs the command form:

```
/weekly-brief [date range]
```

The command defaults to the next 7 days. The skill's briefing takes in every external call in the next 7 days and gives each meeting a company snapshot, attendee profiles, signals and recommended objectives. An optional calendar connector lets the skill find meetings by itself, and otherwise it asks the rep for details.

**Planning the account.** For a broader view, the plugin's other command builds a strategic plan with stakeholder mapping, engagement analysis, opportunities, risks and action items:

```
/generate-account-plan <company>
```

**Before the call.** The `call-prep` skill assembles a company snapshot, a profile for each attendee, signal highlights, tailored talking points, likely objections and a recommended call outcome. Gong/call recording activity gets priority. The calendar rule is the same here: meeting lookup is automatic only when the connector is present.

**After the call.** The same skill logs activities, an account note and role tags. It works from a Zoom or Gong transcript when the optional conversation intelligence connector is set up, and it asks for the rep's notes when it is not.

**The next message.** Asked to write to an attendee, `compose-outreach` produces three personalized formats: email, call script and LinkedIn message. They draw on Common Room signals and hooks from web search, and reflect the rep's company positioning when available. The skill can also enroll the contact in the right sequence, with RoomieAI messages open to review and editing beforehand.